A developer who calls Claude through the Messages API on Microsoft Foundry (hosted on Azure) may want to retry a refusal on a different model without paying to cache the conversation twice. Four models on that platform support this: two Opus models (Claude Opus 5.5 and Claude Opus 5) and two Sonnet models (Claude Sonnet 5.6 and Claude Sonnet 5.5). The feature that does it is fallback credit, and its status there is beta.